**Labelling Zoom API test calls as pass or fail**

Printing a named pass or fail line for each Zoom API test needs only a small async wrapper. It announces the test, awaits the supplied function and hands back the result when the call succeeds. When the call throws, the wrapper reports the message and throws the error onward instead of swallowing it.

```javascript
console.log(`Testing: ${name}`);
try {
  const result = await fn();
  console.log(`Pass: ${name}`);
  return result;
} catch (error) {
  console.error(`Fail: ${name}:`, error.message);
  throw error;
}
```

This is the body of `testAPICall(name, fn)`, from the testing guide of the partner-built Zoom plugin for Claude in Anthropic's knowledge-work-plugins repository.